**Once text is streaming, the model is fixed, right?**

*We show a "written by" label above each reply. I assumed Claude's server-side fallback could only switch models before the first token, so I set the label once.*

That assumption will mislabel some replies. Server-side fallback retries a refused request on another model within the same API call, and in a stream the second model can take over after text has already arrived. An app that labels or logs which model wrote a response has to watch for that handover. It shows up as a `content_block_start` event whose block has type `fallback`, and the block's `to.model` names the new model, so update your label there.

This is a beta feature (header `server-side-fallback-2026-07-01`) on the Claude API and on Claude Models on Google Cloud (Anthropic managed), for supported models such as `claude-opus-5-6`.